**Decision guide: choosing list filters for a Bedrock agent's web tools**

The Anthropic Terraform provider's `anthropic_beta_bedrock_agent` resource, a Managed Agents agent on Amazon Bedrock, has several list-valued filters under `tools.agent_toolset_20260401.configs`. The right one depends on the goal.

**Search should draw on a known set of sites.** Set `web_search.allowed_domains`. Results come back only when their host matches a listed domain or one of its subdomains.

**Search should skip certain sites.** Set `web_search.blocked_domains`. A result is never returned when its host is a listed domain or a subdomain of one.

**Both seem useful.** Pick one. `allowed_domains` cannot be combined with `blocked_domains`, and the reverse holds as well.

**Search needs no domain filter.** Leave the fields out. Either list is rejected when it is empty. When one is used, it holds up to 64 strings, each a plain hostname like "docs.example.com" with no scheme or port, optionally followed by a path suffix.

**Fetching should use URLs from particular server tools.** Set `web_fetch.url_sources.server_tool_results.only.tools`, which names the tools whose results contribute URLs that may be fetched. This list allows 1 to 128 entries, each with a different name, and each name must be "web_search" or "web_fetch".

**Fetching should use URLs from no server tool.** Select `none` under `server_tool_results`. An empty `only.tools` list is rejected.

Empty lists fail in all of these places, but the replacement differs. For the domain lists the field is omitted, while for `only.tools` the `none` option takes its place. Omitting `server_tool_results` would give the default, `all`.